**Q: To win back a customer who went silent, I should open with my strongest pitch, right?**

Not according to the outreach-composer skill in Anthropic's Small Business plugin. It says the first re-engagement message must not sell. A customer who went quiet often did so for a reason, and a pitch confirms they were right to. The skill's instruction is to ask what happened, and mean it. If the customer answers with a complaint, the skill stops the sequence and hands off to one of two other skills in the plugin, `review-reputation` or `ticket-deflector`. Its warning is that continuing to sell over a complaint is how a quiet customer becomes a public review.